**Where does a GitHub repo land inside a Claude Managed Agents sandbox? Can I choose the folder?**

By default, the clone goes to `/workspace/<repo-name>`, so `https://github.com/org/repo` ends up in `/workspace/repo`. To choose a different location, set the optional `mount_path` field on the `github_repository` resource that you pass when creating the session. In Claude Managed Agents (beta), this value names a directory under `/workspace`. A Python example:

```python
{
    "type": "github_repository",
    "url": "https://github.com/org/repo",
    "mount_path": "/workspace/project",
}
```

That entry clones the repository into `/workspace/project`. The spelling is `mountPath` in the Java and PHP SDKs and `MountPath` in C# and Go.